Nadia administers tools for a sales floor where reps want a rundown waiting each morning and a weekly roundup of deals that need attention. These jobs would start on a timer, and she does not want an email sent or a record changed while no one is watching. The README for Anthropic's sales plugin, in the knowledge-work-plugins repository, addresses scheduled runs such as a morning briefing or a weekly deal signals digest.

Each connector, the link to an outside tool like email or chat, can allow, ask or block each of its tools. For scheduled runs, the README advises admins to set send, post and write tools to "ask". With that setting, nothing goes out or changes without a person approving it. Nadia makes the change in each connector's permissions.